Default headers from the Anthropic PHP SDK can be replaced with your own values, though not every header allows it. One example of an exception involves tokens obtained by a CLI sign-in or by Workload Identity Federation, where the SDK stays in charge of `Authorization` and sets it itself. Outside such exceptions, your value wins over the SDK's default. The option that carries these headers is `extraHeaders`:

```php
use Anthropic\RequestOptions;

$options = RequestOptions::with(extraHeaders: ['my-header' => 'value']);
```